Amara is wiring her tutoring agent's conversations into Redis and reuses the connection setup from her caching layer, which returns raw bytes. That setup is wrong for the reference `RedisSessionStore` in the Claude Agent SDK for Python, an example `SessionStore` adapter (copied into your project, not packaged or maintained as production code) that mirrors session transcripts to Redis.

The client must be created with `decode_responses=True`. The adapter calls `json.loads` on each element returned by `LRANGE` and expects `str`, not `bytes`. She builds an async client with that flag and passes the store through `ClaudeAgentOptions`:

```python
import redis.asyncio as redis
from claude_agent_sdk import ClaudeAgentOptions, ResultMessage, query

from redis_session_store import RedisSessionStore

store = RedisSessionStore(
    client=redis.Redis(host="localhost", port=6379, decode_responses=True),
    prefix="transcripts",
)

async for message in query(
    prompt="Hello!",
    options=ClaudeAgentOptions(session_store=store),
):
    if isinstance(message, ResultMessage) and message.subtype == "success":
        print(message.result)
```